An aquarium-supply store's fish-health chatbot must work through both of its AWS Bedrock integrations. The developer wants a single test suite for declined questions and asks which models are listed on both sides.

The tests target classifier refusals, which the Messages API returns when a safety classifier declines a request. The response is a normal HTTP 200 with `stop_reason` set to `refusal`, and `stop_details` explains it. Amazon Bedrock and Amazon Bedrock (bedrock-runtime) share seven listed models: Claude Fable 5.1, Claude Fable 5, Claude Mythos 5.1, Claude Opus 5.5, Claude Opus 5, Claude Sonnet 5.5 and Claude Haiku 5.5. Amazon Bedrock has just one more, Claude Mythos 5, for eight in total.

Those seven make up the shared suite. Claude Haiku 5.5 needs its own case: only client-side fallback and the app's own retry work for it, and its refusals have no fallback credit.